Error handling for a call that adds a Workspace member through the Claude API has two kinds of failure to cover. One kind is the set of general HTTP errors, which any method may produce. The other is the codes particular to the beta Create Workspace Member endpoint, namely `workspace_member_limit_exceeded` and `sandbox_egress_restricted`. To read which particular code came back, look in the response body at `error.details.error_code`.